**Two relatives of Claude Tag's "Something went wrong" error**

"The API rejected the request as invalid, so I couldn't finish this turn. Mention me to retry." works the same way as the catch-all Claude Tag error in Slack, "Something went wrong and I couldn't finish this turn. Mention me to retry." A similar-looking notice, "Something went wrong starting a session. Try again in a moment.", differs in meaning: the session never started. For either one, retry by mentioning Claude in the same thread.